The Python SDK's `repositories.update` method changes a repository's access level in a Claude Tag Bundle when one request carries both lists. The write access and read-only lists can't overlap, so an `owner/*` entry (all repositories Claude's GitHub App reaches in an organization) that covers a repository must also be replaced to make it read-only. This Claude Tag API request (beta, Claude Enterprise only) makes `acme/api` read-only:

```python
client = anthropic.Anthropic()

result = client.beta.organization.claude_tag.bundles.repositories.update(
    "capp_011CZkZjLP1cWxj5EtMmdgbq",
    repositories=["acme-labs/*", "acme/web"],
    read_only_repositories=["acme/api", "acme/docs"],
)
```